Zoom OAuth error 4737 has the message "Can not find the authentication for the access token." According to the OAuth error reference in the Zoom plugin for Claude, it means the refresh token isn't found in the DynamoDB table. The listed mitigation involves Zoom directly: the developer contacts Zoom and requests to reauthorize the app.